**I've always treated `prompts/get` as one request, one finished answer. What can my MCP server do if it needs more from the client before it can build the prompt?**

In Model Context Protocol (MCP) specification version 2026-07-28, a server MAY respond to `prompts/get` with an `InputRequiredResult`. That result indicates that additional input is needed before the prompt can be resolved, and it follows MCP's multi round-trip requests mechanism.

The client then retries the `prompts/get` request. In the parameters of the retry, it includes `inputResponses`, and it also includes `requestState` if the server provided one. For client authors, this means the first reply to `prompts/get` is not always the resolved prompt with its `messages` array, because an `InputRequiredResult` is a permitted response too.